**Is there a Claude plugin that makes crosswords I can print?**

Yes. Crossword Puzzle Maker is a plugin in the Claude marketplace, and Pagespool is the developer that made it. With the plugin added, you ask Claude for a crossword and get back a sheet to print. The starting point is flexible: you can name a topic, supply your own list of words, or base the puzzle on a person. Someone could ask for a crossword about the planets, for example, or hand Claude a dozen words they want in the grid. In the marketplace, the plugin's page has an "Add to Claude" button.